`funding-digest` is a skill in the S&P Global plugin for Claude that generates a one-page PowerPoint slide. The slide summarizes key takeaways from recent funding rounds and from notable capital markets activity. Its coverage follows the user's watched sectors or companies. It is one of three skills included in the plugin.